On a whiteboard, the flow for a genealogy site reads: the person approves on Claude's page, gets an account, and Claude starts reading their family tree. One box is missing.

Sign-up from a connector, part of the signing in with Claude beta, requires the site to have a permission screen. That is the page where a person allows an OAuth client, such as Claude, to access their account with the site. Claude's approval page answers a different request: there the person approves the site's sign-in request to `auth.claude.com`, which asks who they are. Claude's own request asks for access to the genealogy account and goes to the site's authorization server.

The developer adds a page to the site on which the person allows Claude that access, and counts it as a prerequisite. Behavior can change during the beta.